Tomasz runs the electronics bench at a community makerspace, and members keep asking him to set up a Claude add-on that checks their KiCad boards. He likes to know what a tool is made of and what it talks to before he recommends it. The Claude marketplace listing for PCB Checker for KiCad answers this under "What's included," which shows two components. The first is Pagespool for KiCad, and the listing states that it connects to `api.pagespool.com`. The second is `kicad-checks`, which the listing says to use before checking a KiCad board or schematic, before someone orders a PCB (printed circuit board), or when someone asks about findings, fabrication files or a parts list from a KiCad design. Tomasz can tell members that installing the plugin brings in these two parts.